Where does a beta flag go when Claude API requests are sent as a Message Batch from Ruby? It goes on the call that creates the batch, as a sibling of the request list. The Claude Ruby SDK expects `betas:` beside `requests:`, and the call is made through `client.beta.messages.batches` instead of the regular `client.messages.batches`.

```ruby
client.beta.messages.batches.create(
  betas: betas,
  requests: [{ custom_id: "request-1", params: params }]
)
```

The variables `betas` and `params` stand for the beta features needed and the hash of message settings.